Tidio, at the time of Anthropic's customer story, was aiming for 80% automation rates and planned to expand into a comprehensive multi-channel help desk solution. It was also developing self-learning loops, in which Claude analyzes past interactions, extracts knowledge and feeds it back into Tidio's knowledge base. CTO Marcin Gwizdała explained, "If a question and answer look repeatable, we extract it as knowledge and put it into the agent to create a continuously improving system."